**Self-test: Claude Platform OAuth limits and values**

Answer each item before reading the solution beneath it.

**1. A client assertion (the identity provider's JWT that authenticates your app) has `iat` 1791230000 and `exp` 1791237200. The issuer uses default settings. Is it valid?**
No. The gap is 7,200 seconds, and `exp` can't exceed the issuer's maximum lifetime after `iat`, 1 hour by default. The assertion also needs `aud`, `sub` (matching the app's subject pattern, if set) and `iss` exactly as registered through Workload Identity Federation.

**2. Which of `ES384`, `HS512`, `PS256` and `none` will `auth.claude.com` accept?**
`ES384` and `PS256`. The permitted set, shared with Workload Identity Federation, is the `RS`, `ES` and `PS` algorithms at 256, 384 and 512. Everything else is rejected, including `HS256`, `HS384`, `HS512` and `none`.

**3. A PKCE `code_verifier` has 32 characters, and its challenge ends in `=`. What is wrong?**
Two things. The verifier must be 43 to 128 characters, and `code_challenge` is `BASE64URL(SHA256(code_verifier))` with no padding. `code_challenge_method` is `S256`.

**4. Can a pushed authorization request use an archived user profile?**
No. `user_profile_id` must point to a profile in your organization that represents the customer and isn't archived.

**5. What do `organization_shared` and `platform` mean?**
As `connection_type`, the first has an administrator approve for an entire organization. As `connection_auth_target`, the second routes the connection's requests to the OAuth app's owner.

**6. Are these values guaranteed to stay fixed?**
No. Claude Platform OAuth is a Beta Service, prerelease software under your Anthropic agreement (such as the Commercial Terms of Service) and the Service Specific Terms. Its endpoints, parameters and behavior can change, and it might not suit production use.